The support lead at a furniture retailer has tuned how Claude is configured in the returns channel on Slack. A developer is about to add a shared setup to that channel for the holiday season and remove it in January. To be safe, he plans to snapshot the channel's configuration beforehand and write it back after each step.

That restore step isn't needed for these requests. The shared setup is a Claude Tag Bundle, and the Claude Tag API (beta, Claude Enterprise organizations only) adds it with an attach request and removes it with a detach request. Neither request changes the settings of the Slack channel or workspace involved.

He can attach the Bundle in November and detach it in January, and neither call will alter what the support lead configured for the returns channel.